Judging the tone of creative writing, or the accuracy of a free-form answer, is the kind of eval scoring that might once have needed a person. Many such tasks can be handed to Claude by writing a prompt that has it act as the grader. This is model-based grading, one of three common methods in "Building evals", a Claude Cookbook recipe published March 3, 2024. That recipe uses `claude-opus-4-8` in its code and says Claude is highly capable of grading its own outputs.